The root `requirements.txt` of the `anthropics/commerce-agents` repository installs its seven packages and their pinned dependencies:

```bash
pip install -r requirements.txt
```

A Python project scaffolded by the commerce-builder plugin's `/scaffold-commerce-agent` command keeps its own `requirements.txt`. That file pins `commerce-common` and the role's `core` and runtime directories at the recorded ref, meaning the tag or commit noted in the plan, or the project vendors them. An editable path is never used. Each pin has this form:

```
git+https://github.com/anthropics/commerce-agents@<ref>#subdirectory=<PACKAGE_DIR>
```